**Three verdicts compared in `modernize-review`**

The code-modernization plugin for Claude Code uses agents to mine business rules from legacy code, and a second agent checks every citation. Whether a rule is right is a different matter. Only a person who knows the business can tell an intended truncation from a defect, or say whether a threshold is still the policy. The plugin's `modernize-review` command puts each such rule to that person with three options and stores the choice as the `verdict` field in `RULE_REVIEWS.json`.

| Option shown | What it means | Stored `verdict` |
|---|---|---|
| Right | The rule is correct and wanted. | `confirmed` |
| Wrong, or not wanted | The rule misdescribes the code, or the code does this today but should not. | `wrong` |
| Not sure | The rule needs a discussion. | `discuss` |

The middle option covers two different situations: a faulty description of the code, and an accurate description of unwanted behavior. A person can also type a note instead of choosing, stating what is right or the question that needs answering. The note is kept in their words, and they can stop the review at any time.

The verdicts differ in what later commands do with them. Rules marked `wrong` and rules marked `discuss` are both treated as not settled, so `brief` lists them as open questions and never builds a Behavior Contract on them. The commands `transform` and `reimagine` treat the two differently: they will not pin a wrong rule as the oracle, and they stop on a P0 rule that is still under discussion.